**Q: I just upgraded my Claude Pro account to Team with weeks left on my Pro billing period. Do I need to file a refund request?**

Not if you bought Pro directly from Anthropic and upgraded in place. For Pro, Max and Ultra plans purchased that way, the individual subscription is cancelled automatically, and you receive a prorated refund for the unused part of the billing period without asking. The refund is issued about 24 hours after your Team payment goes through. Depending on your bank, it can take several more business days to show on your statement. Any unused credits that you bought directly from Anthropic are refunded as well.